When claude.ai suggested a connector to a wedding-planning app's designer, the developer's approval log showed no entry, although tool calls are normally checked before they run.

The log records `tool_call` events from Inference hooks, a Claude Enterprise feature that asks an organization's AI security server for allow or deny verdicts. The event fires before tool calls run when **Validate tool calls** is on, and it also needs **Check prompts and tool calls**. It might leave out some of claude.ai's own tools, such as those that:

- List, search for, or suggest connectors, plugins, or skills
- Suggest starting research or turning on web search
- Search for other tools
- Switch to a larger model
- End the chat
- Give Claude the user's local time
- Read the user's own past chats and saved memory

These calls and their results stay in the conversation, so its next `prompt` event, if there is one, includes them.